**Accepted values for the tool byte caps**

`tool_use_input_max_bytes` and `tool_result_max_bytes` each default to 10,000 bytes on the Claude Enterprise Compliance API local session messages endpoint, where they limit how much of each tool block comes back. `-1` selects the server maximum of about 1 MiB per string. `0` is rejected with 400 Bad Request, and larger-than-maximum values are clamped. `text` blocks have a fixed cap at that same maximum, no parameter raises it, and they carry `"truncated": true` at the bound.

```bash
curl --fail-with-body -sS -G \
  "https://api.anthropic.com/v1/compliance/apps/sessions/local/clls_01HxKpLmNoPqRsTuVwXyZaBc/messages" \
  -H "x-api-key: $ANTHROPIC_COMPLIANCE_ACCESS_KEY" \
  -H "anthropic-version: 2026-10-21" \
  --data-urlencode "tool_result_max_bytes=-1"
```